**We're moving to Claude Opus 5.6 on Amazon Bedrock. I assume I change the model ID and I'm done?**

There's one check to make first. Claude Opus 5.6 is a Covered Model, and before calling a Covered Model on Bedrock you need to make sure you meet its data retention requirement. Covered Models require 30-day data retention unless you qualify to use them with zero data retention.

In practice, if data retention is turned off for your account and the account isn't confirmed for zero data retention, Amazon Bedrock rejects requests to Claude Opus 5.6. To turn on 30-day retention, open the model's card from AWS's Anthropic model cards and follow its instructions. Once the requirement is met, you can call the model with the inference profile ID `global.anthropic.claude-opus-5-6`.